Marguerite, a freelance web developer, built an accessibility check that she runs with Claude Code on every client site. Nothing in it depends on one codebase. People at her local meetup keep asking for it, and they share no repository with her, so she has been emailing files around.

A Claude Code plugin fits her case. Plugins extend Claude Code with custom functionality designed to be shared across teams and projects, and they can carry skills, each one a folder with a `SKILL.md` file. Distributing skills this way is best when they aren't too project-specific and can be useful to community members beyond the immediate team. Marguerite puts her skill in a plugin and distributes the plugin to a marketplace, where others can discover and install it. A skill tied to one codebase's structure would be better committed to that repository's `.claude/skills`.